**What kinds of entries can go in Claude Code's marketplace allowlist? I'm hoping I don't have to spell out every single location.**

The managed-only `strictKnownMarketplaces` setting accepts eight source types, given in each entry's `source` field: `github`, `git`, `url`, `file`, `directory`, `hostPattern`, `pathPattern`, and `skills-dir`.

Most types match exactly, but three options save you from listing everything. `hostPattern` matches the marketplace host by regex, and `pathPattern` matches filesystem paths by regex. A `github` entry can also use an owner wildcard on Claude Code v2.1.223 or later, which covers every repository under one owner:

```json
{ "source": "github", "repo": "acme-corp/*" }
```